**Q: how many tools in `agent_toolset_20260401`, and which are on if i configure nothing?**

Eight, and all of them. The prebuilt Claude Managed Agents toolset has six shell and file tools, `bash`, `read`, `write`, `edit`, `glob` and `grep`, plus two web tools, `web_fetch` and `web_search`.

This bare declaration enables every one of them:

```yaml
{type: agent_toolset_20260401}
```

So an agent set up that way has web access even though its config never names the web tools. To keep the six shell and file tools without the web, you have to disable both web tools explicitly:

```yaml
type: agent_toolset_20260401
configs: [{name: web_fetch, enabled: false}, {name: web_search, enabled: false}]
```